**Making Claude Cowork follow your own reporting standards**

A team that wants future reports to reflect its own practices has two options in Claude Cowork, each taking a few minutes of conversation. It can ask Cowork to "make what we've done in this task so far into a skill," which saves the completed work for reuse. Or it can ask Cowork to "edit the /performance-report skill with my feedback," which adapts the version shipped in the Marketing plugin. The second option is customizing a plugin skill, and such skills are meant as starting points.